A "with 1M context" option for supported models appeared in two Claude Code setup commands in release 2.1.111. Running either command again now draws its model candidates from the pins already in place, and a user who has set `CLAUDE_CONFIG_DIR` sees the real location of `settings.json`. The two commands that gained these behaviors are `/setup-bedrock` and `/setup-vertex`.